**My plan was to feed Claude one document at a time, tax return first and statements later, so it doesn't get overwhelmed. Good idea?**

Upload everything at once. Claude Opus 5.5 synthesizes across your whole document set before it builds anything, and much of the value lies in the interactions it finds between your tax returns, investment statements and Social Security estimates. Those items cascade through each other, so a partial upload gives it fewer connections to work with.

A more complete set produces a stronger analysis. Gather the files, including your monthly expense breakdown, and hand them to Claude Opus 5.5 together when you ask it to analyze your financial plan.